**Copy link in the Claude plugin share dialog**

**Copy link** is a control in the share dialog of a Claude plugin on Team and Enterprise plans. It copies a link to the plugin's page, and only the people you've shared the plugin with can open that link. The behavior changes when a published copy of the plugin is available to everyone in your organization. **Copy link** then copies a link to the published copy, which anyone in the organization can open.